**Base64 text appearing after a copy in Claude Code**

A block of base64 spilling into the window after you copied a long passage was a symptom seen with Claude Code versions earlier than v2.1.219. It occurred when the selection ran past about 570 characters and the session was inside GNU screen. From v2.1.219 on, long selections made in fullscreen rendering (a research preview) under GNU screen are placed on the clipboard too.